The expected signature for a Zoom Scribe webhook, in the partner-built Zoom plugin's batch example, is the text `sha256=` followed by a hex digest. That digest is an HMAC-SHA256 keyed with the webhook secret through `crypto.createHmac('sha256', secret)`. The signed message has the form `v0:${timestamp}:${rawBody}`, where `rawBody` is the raw request body.

```js
const message = `v0:${timestamp}:${rawBody}`;
const expected = `sha256=${crypto.createHmac('sha256', secret).update(message).digest('hex')}`;
```

These two lines open the JavaScript function `verifyZoomWebhook`, whose parameters are `rawBody`, `timestamp`, `signature` and `secret`.